`forceLoginMethod`, `forceLoginOrgUUID`, `allowedProviders` and `cleanupPeriodDays` appear together in `settings-hipaa.json`, the HIPAA settings example in the anthropics/claude-code repository. They are the four keys from the setup page "Set up Claude Code (local mode) for a HIPAA-ready organization". With them in place, Claude Code (local mode) refuses cloud providers, LLM gateways, custom base URLs, and sign-ins to other organizations. The example file is meant to be deployed as `managed-settings.json`.